**Getting both performance and token efficiency from a coding product**

A developer who wants a coding assistant that performs well and also uses tokens efficiently has three levers on Claude Sonnet 5. The first is to require fewer interactions from the human user. The second is to give the product autonomous features, with an auto mode as one example. The third is the effort parameter, which controls how much capability Claude applies relative to token spend: set it to `high`, the Claude Sonnet 5 default, or to `xhigh`.